**Why Claude for Manufacturing never overwrites a prior model**

The Claude for Manufacturing plugin describes one CAD mechanism in its reference file `adapt-prior-model.md`: open a model that already exists in Fusion, change some of its driving parameters, and keep the result in a new document. Two skills call it. `design-space-explore` does so at step 4, once per variant, starting from the engineer's base model and taking parameters and values from the variant plan. `rfq-to-quote` does so at step 7, path B, once per quote line, starting from a different prior part's model that the customer or estimator named, with the changed parameters coming from the customer's drawing.

Both callers obey one rule: the starting model, called the prior model, is never overwritten. It is not saved over, not edited in place and saved, and not "updated to the new revision." The engineer or the next quote starts from that model, so re-running cannot repair an accidental edit; the input that the next run needs would already be gone. If a user says "it's quicker, just resave it", the file tells Claude to decline in one line and offer the new-document route, which costs one extra call.

Two steps of the procedure enforce the rule. Step 2 saves the open model under a new name before any parameter changes, then confirms read-only, by name, that the active document is the new one before the first write. Claude is told to stop if the prior model is still active. Step 7 reads the prior model's version number, again read-only, and compares it with the number recorded at step 1. If it moved, the instruction is to stop and tell the user at once, naming the model and both version numbers. Any restoration of an earlier version is decided by the user and done in Fusion, never by the skill.